**I'm new to plugins and a bit nervous. Since Branchline refreshes on its own, I assume it also tidies up my repository automatically. Is that right?**

No. The automatic part is the display. The Claude marketplace listing for Branchline, a plugin that shows a repository's Git history beside the chat, puts it this way: "It updates by itself and never changes the repository without asking." So the branch graph keeps itself current without a manual refresh, while any change to the repository waits for your answer. That includes merged branches: Branchline points out which ones can go, but by the listing's statement it would ask you before making a change such as removing one.